**Map markers drifting toward the corner**

Jonas runs a video game guide site. He sends 3840x2160 px screenshots to Claude Opus 5.6 through the Claude API, asks where each treasure chest is, and draws a marker on the original screenshot. The markers miss the chests, all pulled toward one corner.

When asked for points or bounding boxes, Claude Opus 5.6 answers in absolute pixel coordinates, measured on the image it processed after any resizing. On this model's high-resolution tier, a 3840x2160 px image is downsized to 2576x1449 px, so the numbers describe that smaller picture.

Jonas has two fixes. He can resize each screenshot himself to fit the model's limits and draw on that version, or he can rescale the returned coordinates to match the original. Either way, Claude's localization output is approximate, so he checks the markers before publishing a guide.